**All three of my eval metrics are numeric scores, with nothing pass/fail. Which one will the report treat as the main number?**

The first one you list. In a `/claude-api build-eval` eval, metric ids and labels are declared under `metrics` in `.claude/hillclimb/<flow>/_state.json`. The headline metric is the first entry with `kind: "binary"`, and when no binary entry exists, it is simply the first entry. That headline is what the Summary tab, the lite report, the trajectory file and `--verify` track.

Take care if you add a binary metric later, since the first binary entry wins the headline over your numeric ones. A constant format check in that position would displace the metric you actually care about.